After deliveries to a Claude API telemetry destination (an OpenTelemetry export target) are resumed, its `delivery_health` object, which holds `last_error`, `last_error_at` and `last_success_at` under `traces`, is not reset by the change. Resuming is done through the beta endpoint `POST /v1/organizations/telemetry_destinations/{destination_id}` by setting the `state` parameter to `{"type": "enabled"}`.